**Locating broken JSON and seeing findings sooner**

Broken JSON in a `.mcp.json` file or a settings file became easier to track down in Claude Code 2.1.326, because the error message reports both line and column. Another improvement in that version removed a silent wait: findings now appear along the way, ahead of the full report, when a user runs `/doctor`.